**Q: Reviewing a pull request where the Claude SDK client is constructed with an empty argument list. No key, no token. Is that a bug?**

Not if the developer has signed in with the `ant` CLI. Running `ant auth login` saves an access token on the computer, and a Claude SDK client created with no arguments finds and uses that token on its own. The Java SDK is the one variation: there, the client picks up the sign-in through `fromEnv()`.

Check the environment before assuming the sign-in is what's in use. When `ANTHROPIC_API_KEY` is set, the SDK uses that key and doesn't look for a CLI sign-in. A credential that the code passes directly to the SDK ranks ahead of that variable.